Should the certificate name the bare hostname or the longer address that Claude actually calls? A developer of a furniture workshop's parts lookup is about to sign one for the bare hostname alone.

The quickstart for MCP tunnels on Claude Platform (research preview) puts both into the proxy's server certificate: the tunnel domain and its wildcard. The wildcard form matches an address such as `echo.<your-tunnel-domain>`, where the sample MCP server is reached. The names come from an OpenSSL extension file, written here on macOS or Linux with `TUNNEL_DOMAIN` already exported:

```bash
cat > data/tls.ext <<EOF
subjectAltName = DNS:${TUNNEL_DOMAIN},DNS:*.${TUNNEL_DOMAIN}
authorityKeyIdentifier = keyid,issuer
extendedKeyUsage = serverAuth
EOF
```

Besides the names, the file sets the authority key identifier and marks the certificate for server authentication. He applies it at signing time by passing `-extfile data/tls.ext` to `openssl x509 -req`.